**Test users (Linked billing, Claude Platform OAuth)**

Test users are added to an app by its developer as part of testing it when the app uses Linked billing. Linked billing is one of the two things in Claude Platform OAuth that an application can add a Claude button for; the other is sign-in. Claude Platform OAuth is a Beta Service, meaning prerelease software provided under the developer's agreement with Anthropic. Its endpoints, parameters, and behavior can change while the beta lasts, and it might not be suitable for production use.